"Getting started" is the opening section of "AI Capabilities and Limitations", a Claude Academy course. It holds three lessons, listed in this order: "Intro to AI Capabilities and Limitations", "What We Mean by AI" and "How AI Gets Its Character". The Next Token Prediction section comes immediately after these three.